Was the request refused, is there a credit token, and should the partial response be continued? Code that retries a Claude API request on another model under the fallback credit beta (header `fallback-credit-2026-07-01`) needs all three answers. They come from `type` (the value `"refusal"`), `fallback_credit_token` and `fallback_has_prefill_claim`, respectively. All three fields live in the response's `stop_details`, which Python code confirms is there before touching its fields:

```python
details = response.stop_details
if details and details.type == "refusal":
    token = details.fallback_credit_token
    if token and details.fallback_has_prefill_claim is not False:
        ...  # try continuing the partial response
```